A drone inspection firm's developer is writing a help note that tells field crews how large an attachment to Claude may be, and he wants the exact byte count at the top of the range.

With file checks (beta) in Inference hooks, the Claude Enterprise feature that asks an organization's AI security server for a verdict on uploads, the cap is **Largest file size (MB)** under **Check files**. Its default and its maximum are both 30, and it takes whole numbers from 1 to 30, so 12.5 or 40 can't be entered. One MB here is 1,048,576 bytes, which makes the top setting 30 × 1,048,576 bytes. His note should add that the cap belongs to file checking: once **Check files** is turned off, the organization's size limit no longer applies.